**Questions and answers: Claude connectors for apps used outside work**

*What did Anthropic announce?*
The Claude changelog reported that fifteen everyday apps now connect to Claude. They do so through connectors, the links by which a person connects a service to Claude. With this change, connectors extend to apps from life outside work.

*How can a person tell whether an app they use is included?*
They can check it against the fifteen names. From A to I, these are AllTrails, Audible, Booking.com, Instacart, Intuit Credit Karma and Intuit TurboTax. From R to T, they are Resy, Spotify, StubHub, Taskrabbit, Thumbtack and Tripadvisor. The last three are Uber, Uber Eats and Viator.

*What does Anthropic suggest doing with them?*
The changelog entry offers two ideas, a trip and a dinner. In either case, the suggestion is to ask Claude for help with the planning and to draw on the apps that the person already uses.

*Does a service have to be connected again for each new conversation?*
No. Anthropic's wording is: "Once you connect a service, it's available in every conversation." Someone who connects Viator while planning a trip in one conversation will have Viator available in the next conversation too, and the same holds for Audible, StubHub or any other service they have connected.